The OAuth scope of a token minted through Workload Identity Federation (WIF) on Claude Platform limits which Claude API endpoints that token can call. WIF exchanges an identity provider's JWT for a short-lived Anthropic token, and the matched federation rule grants the scope. When an endpoint falls outside that scope, the request returns `403` even though the exchange succeeded. To resolve it, read the rule's `oauth_scope` value and compare it with the OAuth scopes that the endpoint needs.